Windows users of Claude Code gained a new tool for PowerShell on March 26, 2026. It was not switched on automatically, because it shipped as a preview that each user had to opt into. The addition came with Claude Code 2.1.84 and is called the PowerShell tool, offered for the Windows platform.